**Q: Long-running thread, started before our Google Calendar connector was added to Claude Tag. Do I have to abandon it?**

You can keep the thread. In an existing thread, ask Claude to use the service by name, for example:

```text
@Claude use Google Calendar to list today's events
```

Naming the service is the step for older threads, because automatic pickup applies to new threads: a thread started in a channel where the connector is on gets it on its own. The same approach works for the other two Google services in Claude Tag, so say "Google Drive" or "Gmail" when you need one of those. The connector must be on in the channel that contains the thread.